To ship in a given Model Context Protocol (MCP) specification release, a proposal (a SEP) has two things to complete by soft freeze, the milestone 2.5 months ahead of the release that fixes its scope. Its pull request has to be merged, and its sponsor has to have checked every required artifact, among them the changes to the specification, a reference implementation, and conformance tests where those are required. The SEP does not have to wait for SDKs to implement it. Passing that sponsor verification gives the SEP the status called Final.